A high school biology teacher has a study guide saved as a file and wants it turned into a scored test that students can fill in online. Building each question by hand would take most of her evening.

Form Creator, a plugin listed in the Claude marketplace at claude.com/marketplace/plugins/form-creator, is made for this kind of job. According to its listing, it creates Jotform forms and graded quizzes from either a description or a file. The teacher could supply her study guide, or describe in words the quiz she wants.

The listing page has an "Add to Claude" button. The plugin works through a Jotform account: users connect their account, and they can then work with the forms they can access.